**Q: I set up per-workspace keys on Claude Platform last time, and now I'm planning the same layout for Claude Enterprise. How many keys should I provision?**

One. The per-workspace layout doesn't carry over. On Claude Enterprise, a customer-managed encryption key (CMEK), meaning your own key that wraps the data keys Anthropic uses to encrypt stored data, protects the whole organization. An organization can have only one key.

What you remember is correct for Claude Platform, Claude Platform on AWS, and Claude Models on Google Cloud (Anthropic managed), where a key protects a workspace and one key can serve several workspaces. For Claude Enterprise, plan around a single key at the organization level. Which data that key protects also depends on the product.